An active status does not prove that a scheduled deployment in Claude Managed Agents (beta) is starting sessions. On Claude Platform on AWS, a retired model makes every cron trigger fail while the deployment stays unpaused. A deployment that runs its sessions with async tools also stays unpaused when a run's session can't use those tools, and the remedy for repeated failures of that kind is a deployment update that turns async tools off. Both cases leave failed deployment runs whose error type is `session_creation_rejected_error`.